**Q: Changed where the Claude for M365 add-in is served from. History is now blank. Deleted?**

Not deleted, but unread. Browser storage follows the page's address, meaning its scheme, host, and port, and Claude for M365 normally loads from `https://pivot.claude.ai`. Serving the add-in from a different host, from a different port, or over `http` instead of `https` changes that address, so the browser hands the add-in a new, empty store. All reading and writing now happens there.

The previous store, with its chat history, uploaded skills, connector registrations, and credentials, still exists on the device. Nothing reads it while the add-in runs at the new address.